**Q: The grader in my prompt eval gave one of Claude's answers a 4 out of 10. That means the answer was a failure, right?**

Not quite. A grader scores the quality of each response in a prompt evaluation, typically from 1 to 10. The Claude Academy course "Claude with Google Cloud's Vertex AI" describes that typical scale this way:

- A 10 is a perfect answer with no room for improvement.
- A 4 is adequate, but there is definitely room for improvement.
- Lower scores indicate poor responses.

Your 4 therefore marks an answer that is adequate and can clearly get better. Average it with the scores for your other responses to measure the prompt's overall performance, then revise the prompt and run the evaluation again.